**`AsyncAnthropicFoundry` (Anthropic Python SDK)**

`AsyncAnthropicFoundry` is the asynchronous Foundry client in the Anthropic Python SDK. It is imported from `anthropic` and created with `api_key` and `resource`, the latter naming the Foundry resource. Requests made with it are awaited: `await client.messages.create(...)` goes inside an `async def main()` function, and `asyncio.run(main())` starts that function.

```python
from anthropic import AsyncAnthropicFoundry

async def main():
    client = AsyncAnthropicFoundry(
        api_key="...",
        resource="my-resource",
    )

    message = await client.messages.create(
        model="claude-sonnet-5-6",
        max_tokens=1024,
        messages=[{"role": "user", "content": "Hello!"}],
    )

    for block in message.content:
        if block.type == "text":
            print(block.text)

import asyncio
asyncio.run(main())
```